**A friend on Claude Pro has Claude clicking around in her apps. I'm on a Team plan, so I assumed I'd have that too, but I don't. What gives?**

That feature is computer use, in which Claude operates apps on your computer directly by clicking, typing and navigating the screen. Pro, Max and Ultra plans have it. On Team and Enterprise plans it is in beta and is reaching organizations gradually, and it works only after an owner turns it on. So your organization may not have received it yet, or an owner may not have enabled it. On any plan, computer use works only while Claude Desktop is open, and the default prompt before permanent deletion in connected folders doesn't apply to it.